To protect the proxy's VM and disk, certain rights are ruled out for every identity that a session can use. That covers the cloud identity of the runner and its Kubernetes service account. Each runner also runs as a non-root user, knows where the proxy is, trusts the certificate authorities (CAs) created for the proxy, and reaches only the destinations that the egress rule, its outbound limit, permits. Claude Code self-hosted runners meet these requirements once they are set up behind the self-hosted Agent Proxy, a public beta feature.